**The "continue from where you left off" request on the Claude Messages API**

The continuation request recovers the rest of an answer that ended with `stop_reason` `max_tokens`, meaning the output reached the request's token limit. Its messages are the original prompt, an assistant message with all text gathered so far, and a short user instruction to carry on. If the request enables Resumable Messages (beta), this approach can lose text. In Python, with `full_response` as the accumulated text:

```python
messages = [
    {"role": "user", "content": prompt},
    {"role": "assistant", "content": full_response},
    {"role": "user", "content": "Please continue from where you left off."},
]
response = client.messages.create(
    model="claude-opus-5-6", messages=messages, max_tokens=4096
)
```